A Claude Code user who wants a new session that never occupies the foreground can launch it with the command below, where `[task]` stands for the work to be done:

```
claude --bg [task]
```

If the session already exists, the `/bg` command handles it instead by adding it to agent view, the place Anthropic introduced in May 2026 for managing all Claude Code sessions.